### What makes Claude think for 5 tokens one time and 150 the next?

*Same settings, very different amounts of reasoning. Is it random?*

It follows the input. Under adaptive thinking on the Claude API (`thinking` set to `{"type": "adaptive"}`), Claude weighs two things: how complex the input is, and whether reasoning would improve the answer. A factual question can get no thinking block, while a multistep problem gets a long one.

One test at the default effort shows the scale. A question about a capital city took 0–6 thinking tokens, and a pricing problem with two options took 90–163. Those ranges come from a single test, so read them as an illustration of how far apart an easy and a harder prompt can land.